**Where each file goes in a Claude plugin**

When arranging a Claude plugin (a folder bundling skills, MCP connectors, commands, and agents), put the working components at the top level of the folder. That covers the `skills/` directory, the `commands/` directory, the `.mcp.json` file, and everything else apart from the manifest. The manifest, `plugin.json`, is the single file that sits in a subfolder of its own, named `.claude-plugin/`. A plugin whose manifest is stored anywhere other than `.claude-plugin/plugin.json` won't be accepted by Anthropic's directory.